An advertiser emails an ad-operations manager asking exactly why a banner was rejected, and why a resubmission was handled differently. The manager has only a paragraph of generated explanation and no record of what changed in the review prompt last week.

The Claude Cookbook guide "Content policy enforcement with Claude" lists what production moderation needs instead. First, identical inputs must lead to identical decisions. Second, each decision needs an evidence trail showing the rule, the assertion that was checked, and the expected versus actual value. Third, policy must live in versioned, diffable rule artifacts that can be replayed.

The guide's Python pipeline meets these needs by having Claude compile the policy into a JSON ruleset and extract typed fields from content. A rule engine with no model applies the rules to the fields and records a per-assertion audit trail.